**Q: How many Claude Code instances can I run side by side with Git worktrees? Is two the practical ceiling?**

It isn't. The worktree approach scales to as many parallel Claude Code instances as you can manage. A four-way setup has four VS Code windows open at once, each on its own worktree (a complete project copy on a separate branch) with its own assignment:

- Update document tests
- Add logging
- Add note-taking tools
- Add a subtract tool

All four features move forward simultaneously instead of sequentially, and each instance stays in its isolated environment until its branch is committed and merged back into main. In effect, your development capacity multiplies by the number of instances you run.